**I'm writing up Claude Tag for our admins and keep getting confused. Is there a simple rule for when it acts as itself in Slack and when it acts as the user?**

The rule follows the kind of conversation. Channels and group direct messages are the shared surface, where Claude Tag works under its service identity, meaning its own accounts in your tools. One-to-one direct messages are personal and run on the member's connected Claude account, although the Claude GitHub App still authors pull requests opened from them.

Two exceptions cross that line. When a member's own connectors serve their request in a channel or group DM, that work uses their permissions and carries their name. And a one-to-one DM from someone without a connected Claude account runs as Claude Tag.